TRY, the Norwegian communications group, uses Claude Enterprise in creative strategy as a "strategic AI sparring partner" for client strategy development, according to Anthropic's case study. Other strategy uses are creative brief enhancement, concept testing and refinement, and market and competitive analysis. In content development, TRY applies Claude to content strategy, multi-channel content adaptation, media analysis and trend identification, and tone of voice generation and consistency.